An application that relies on the Claude API's default effort gets `high` from legacy Claude Opus 5 but `medium` from its successor. The newer model also keeps adaptive thinking always on, extends the knowledge cutoff from May 2026 to Oct 2026, and charges $4 / $20 per million input / output tokens instead of $5 / $25. The 1M context window and 128K max output stay the same. That successor is Claude Opus 5.6, the current Opus model.